An engineering team with no system connectors and no CAD backend can still get a ranked comparison of its design options and a decision memo. Two things are enough: a trade study matrix that has been filled in with criteria, weights, options and scores, and figures pasted into the conversation. The skill that runs entirely from those inputs is `trade-study-report`, which ships in Anthropic's Claude for Manufacturing plugin in the `anthropics/claude-plugins-official` GitHub repository.